**Must past advice be deleted when consultations stop?**

No. A developer who stops offering second-model consultations partway through a Claude API conversation can leave the earlier results in the history. Dropping the beta advisor tool from `tools` keeps the model from calling it on that turn, and the old `advisor_tool_result` blocks are accepted as long as requests keep the `advisor-tool-2026-03-01` beta header. A 400 remains possible for other reasons: an advisor call may still be pending, or the change to `tools` may invalidate thinking blocks that the history already holds.